Priyanka maintains a Windows digital-signage app and is about to pass its pixel buffer to a color conversion routine so the slides can appear as video in a Zoom session. Before wiring it up, she wants to know what byte layout the routine expects from her.

Despite its name, `RGBToYUV420` in the Zoom plugin's Send Raw Video example for the Windows Video SDK (anthropics/knowledge-work-plugins) reads its input in BGR order with 3 bytes per pixel. For the pixel at column `x` and row `y`, it starts at index `(y * width + x) * 3` and takes blue at offset 0, green at offset 1 and red at offset 2:

```cpp
int rgbIndex = (y * width + x) * 3;
int R = rgb[rgbIndex + 2];  // BGR order
int G = rgb[rgbIndex + 1];
int B = rgb[rgbIndex + 0];
```

If her buffer puts red first, the function will read red as blue; the example names an RGB/BGR order mismatch as a cause of wrong colors.